**Content scans and Git-synced plugin updates**

Git-synced updates to member-owned plugins gained a waiting option in a Claude Platform release dated January 7, 2027. Such an update became able to wait for its content scan. During that wait, the member kept the version of the plugin that they already had. The change concerned plugins owned by members and updates that arrive through Git sync.